Agent Skills, often called simply Skills, are folders of instructions, scripts, and resources that Claude can load when a task calls for them. Anthropic introduced them so that Claude performs specific tasks better, such as working with Excel or following an organization's brand guidelines. Claude apps were already using Skills before the launch to create files like spreadsheets and presentations. With the launch, users gained the ability to build their own skills and use them across Claude apps, Claude Code, and the API.